**`client.beta.agents.versions.list`**

`client.beta.agents.versions.list` lists the versions of one Claude Managed Agents agent. The method belongs to the `beta` namespace of the Anthropic Python SDK and takes the agent's ID as the keyword argument `agent_id`. Versions appear in the response's `.data`. An agent gains a version each time it is updated, and every historical version stays queryable. The snippet counts them, using an `Anthropic()` client named `client` and an existing agent object named `agent`.

```python
versions = client.beta.agents.versions.list(agent_id=agent.id)
print(f"agent has {len(versions.data)} versions")
```